**Q: Account `804820989669` keeps assuming roles in our AWS account and nobody here recognizes it. We recently connected a bucket for Enterprise Frontier Safeguards. Related?**

Yes, if the roles are the ones that your storage setup created. For Enterprise Frontier Safeguards (in beta) on Claude Platform on AWS, the Claude Console's setup files name Anthropic AWS account `804820989669`.

Confirm it against the setup file that you used. Every `AssumeRole` call into the IAM roles that your setup created should come from the Anthropic account named in that file. You can review the calls in AWS CloudTrail **Event history** in `us-east-2`, even if your bucket is in another region. If you find any other caller, contact your Anthropic account team.